The product manager of an astronomy Q&A app wants one firm number: how much larger will prompts be after leaving Claude Opus 4.6 for Claude Mythos 5.1? Some prompts are chatty questions and others are tables of star coordinates.

"Roughly 30 percent more tokens" describes Claude Fable 5, 5.1 and 5.2 and Claude Mythos 5, 5.1 and 5.2 relative to models before Claude Opus 4.7, but it is an approximation, and the exact increase depends on the content. The token counting endpoint gives the app's own figure, since it counts under the tokenizer of the `model` passed. In Python, the developer counts one request twice:

```python
import anthropic

client = anthropic.Anthropic()
messages = [{"role": "user", "content": "Why does Mars look red?"}]

for model in ["claude-opus-4-6", "claude-mythos-5-1"]:
    response = client.messages.count_tokens(model=model, messages=messages)
    print(model, response.json())
```

Comparing the two `input_tokens` values shows the difference. Repeating the comparison with a coordinate table covers the second kind of prompt.